**Corrupted JSON-RPC messages in a Kotlin MCP server on STDIO**

When a Model Context Protocol (MCP) server uses the STDIO transport, meaning standard input and standard output, any stray write to stdout damages its JSON-RPC messages, and the server breaks. In Kotlin, one ordinary call produces exactly such a write, because stdout is its default destination. That call is `println()`, and it must never appear in a STDIO-based Kotlin MCP server. HTTP-based servers are exempt, since stdout logging does not interfere with HTTP responses.